No caches, no temp files, and nothing written to disk: these are the reasons one document-to-text tool in Anthropic's Claude for Healthcare plugin describes itself as PHI-safe (PHI being protected health information). The tool is doc-extract, a single stateless script whose run consists of reading the input file and printing a JSON result to stdout. Because it stores nothing itself, callers own any caching they want to do.